**Activate External Storage (Claude API, beta)**

Activate External Storage is the Claude API's beta endpoint that verifies pending External Storage and makes it available. External Storage is a bucket registered from the organization's own cloud account.

```
POST /v1/organizations/external_storage/{external_storage_id}/activate
```

Verification applies only to storage that is still pending. If the storage is already available, active or draining, the endpoint returns it unchanged and runs no check on it.